AI Fluency for Scientists (beta) is a course on Claude Academy, available at academy.claude.com/courses/ai-fluency-for-scientists. It is a structured program that teaches scientists how to approach their work in an AI-fluent way. The course carries a beta label, and its intended learners are working life scientists, whether they do bench, computational or clinical research.